To hand a Slack channel back from Terraform while it remains in Claude Tag (beta API, Claude Enterprise organizations only), your configuration has to say which resource is leaving and that it mustn't be destroyed. The address goes in `from`, and `destroy = false` goes in an inner `lifecycle` block. Together they form a `removed` block, written in place of the old resource block and put into effect by `terraform apply`:

```hcl
removed {
  from = anthropic_beta_claude_tag_slack_channel.incidents

  lifecycle {
    destroy = false
  }
}
```